**Deltas without a mechanism**

A delta without a mechanism is a change in eval score that cannot be tied to any behavior of the app. In hill-climbing on a Claude-powered app, acceptable explanations include a shift in how often the tuned mechanism engaged or specific cases flipping in the traces. Where nothing of that kind can be shown, the movement is as likely to be noise or a measurement artifact as true improvement, and it deserves distrust.